**Returning a custom tool's output to an Amazon Bedrock session**

After a client runs a custom tool for a Managed Agents session on Amazon Bedrock (beta), it has to report the outcome and say which call it belongs to. It does so with a `user.custom_tool_result` event. The link to the call is the id of the original `agent.custom_tool_use` event, placed in `custom_tool_use_id`. Output can go in the optional `content` array as text, image, document or search result blocks, and a failed run can be flagged through the optional `is_error` boolean.